`POST /v1/organizations/workspaces` and `POST /v1/organizations/workspaces/{workspace_id}` set a workspace's External Storage or human review when they are sent with `inference_data_privacy`. In that form each Admin API request is a sensitive action, so a Claude Console organization requires an `org:admin` access token by default. A Console Admin API key cannot send it even after an admin turns on **Allow API keys to perform sensitive actions**, because that key belongs to no user or service account.